Priya hosts a gardening podcast and is about to send her first newsletter. She has a website and a logo, but no template, no wording and no idea how to build a layout that adapts to phones.

Her case fits `design-email`, a skill in the Email Design & Copy - Automations.app plugin for Claude. It takes a website URL and an optional brand kit and turns them into a complete branded email. The result includes a subject, a preheader (the preview line shown with the subject), the copy, downloadable responsive HTML and a plain text version. New email templates, newsletters and announcements are among its intended uses. Priya would give it her podcast site's URL, add a brand kit if she has assembled one, and download the HTML.